Turning rough weekly notes into something a team can edit takes a chat request in Claude. A person pastes the notes, asks Claude to put them in a doc the team can edit, and names the details to include, such as what is due, who owns what, and anything carried over from last week. The result appears beside the conversation as an artifact, Claude's term for docs, decks, and similar items made from a chat, subject to what the plan includes.